`workflow_run_phase_id` appears on both phase events of a workflow run in Claude Managed Agents (beta), next to `workflow_run_id`. The events are `workflow_run.phase_started`, sent when the run enters a phase, and `workflow_run.phase_ended`, sent when it leaves. Only the latter also includes `phase_started_id`. SDK spellings of the phase ID field are `workflowRunPhaseId` in Java, `workflowRunPhaseID` in PHP and `WorkflowRunPhaseID` in C# and Go. Phase events require an agent with dynamic workflows turned on.